**Why does the preserved thinking migration want to send three requests before it has even looked at my sessions?**

Those belong to Scope, the first of five steps in `/claude-api preserved-thinking-migration`, a `claude-api` skill subcommand in Claude Code. Preserved thinking keeps a `thinking` block valid only while the `system` prompt, `tools`, and preceding messages are unchanged.

Scope does two things. It works out whether your integration is affected, and then it sends three test requests to confirm that the API reports an edit made on purpose. The remaining steps are Find, Measure, Fix, and Report.

Be aware that the three requests go to the real Messages API and are billed at the model's normal rates. The skill tells you the cost and asks for approval before sending them.